**Q: Which prompt-writing techniques does Claude Academy's Vertex AI course go over?**

Four techniques have their own lessons in the "Prompt engineering techniques" module of the Claude Academy course "Claude on Google Cloud": being clear and direct, being specific, structuring prompts with XML tags, and providing examples. An introductory lesson titled "Prompt engineering" comes before them, and the "Quiz on prompt engineering techniques" comes after. This is the third module of the course, placed right after "Prompt evaluation" and right before "Tool use with Claude".